Before asking Claude Platform's Compliance API for an organization's Security posture results, a client should call List organizations and note the `uuid` of the linked organization it wants to read. Guessing or substituting another identifier does not work, since the endpoint answers 404 to every value that is not such a `uuid`. The value obtained this way fills the `organization_id` path parameter of `GET /v1/compliance/organizations/{organization_id}/security_posture`.